**Evals, Transcripts and Summary tabs in the full viewer**

The full viewer produced by the eval hill-climbing report builder adjusts its tabs to what is on disk. With a single variant in the flow directory (only `baseline/`, or no `_state.json` yet), it presents just the Evals and Transcripts tabs. The Summary tab hides itself automatically and appears once a second variant exists for comparison. The report builder, in its full or lite form, can be run at this early stage for a look at a Claude-powered app's baseline results.